**Q: Leadership isn't sold on our agent idea yet, and we don't have real data access. What's the best way to win them over?**

Build the prototype on mock data and show it as quickly as possible. That is the advice in Anthropic's December 14, 2026 article "Don't let infrastructure slow down your agent build" for teams still deciding whether a use case is worth it. The article adds that it generally recommends this in all instances, and it gives two reasons. It says Claude is very good at working backwards from prototypes, and it says a live demo that looks real will persuade your teams more than any architecture diagram.